Saturday's timed run of a parking operator's rate-update agent still shows no result on Monday. It reached a step that needed a yes or no, and no program was listening.

In Claude Managed Agents, a tool call whose `evaluated_permission` is `ask` pauses until a client answers. Nobody streams a scheduled session, so the call waits indefinitely.

The fix has two parts. First, the developer writes a handler for the `session.status_idled` webhook and registers its URL in Console. The handler lists the session's events and answers each paused call with `user.tool_confirmation`. It denies the call unless the operator has supplied a rule for allowing it.

Second, that webhook might not come when async tools are enabled. A timer therefore also lists the events of `running` sessions and answers the paused calls it finds there. Each call is answered exactly once.